A platform lead at a game studio runs Claude Desktop in a setup where the sandbox is required. His engineers ask whether that requirement rules out a coding mode they'd like to use, and he looks for a switch that permits it.

The managed key `codeModeWithSandboxEnabled` is that switch: it allows Code Mode where the sandbox is required. It's a boolean, and it arrived in Claude Desktop v19.39161.1 (2026-12-17), whose release entry also covered 19.39161.0, the build that some computers got first.

For MDM deployment by plist or registry, he uses the key name as written. For a local file or bootstrap remote configuration, it goes inside the `codeSurface` object:

```json
{
  "codeSurface": {
    "codeModeWithSandboxEnabled": true
  }
}
```